**Branch status in Remote Control and cloud sessions**

Remote Control and cloud sessions in Claude Code, on desktop and web, gained more branch information in version 2.1.348, released December 15, 2026. They began showing how far the session's branch was behind its base. They also indicated when the branch's pull request had new commits to pull.